Minutes Conversation Memory, a Claude marketplace plugin that stores meetings as local markdown, can run its AI pass again on meetings and memos that the user has edited. Three features accompany the re-run. Output is preview-first, so it is shown before it is applied. Writes are backup-on-apply, so a backup is made when changes are written. Merges are edit-preserving, so the user's edits are kept.